**Q: Which factors does the employment-legal international-expansion skill weigh for EOR versus entity?**

The skill, from Anthropic's claude-for-legal repository, uses a six-factor trade-off table covering headcount in 12 months, timeline to first hire, strategic commitment, cost sensitivity, control needs and IP sensitivity.

An EOR (employer of record) is favored by fewer hires, a short runway to the first hire, testing the market, an acceptable EOR markup, low control needs where the EOR employer handles local HR, and lower IP sensitivity.

A legal entity is favored by more hires, a longer available runway, a long-term presence, scale that makes an entity more efficient, high control needs where the company wants a direct employer relationship, and higher IP sensitivity, since entity ownership is cleaner.